An operations lead at a moving company, Dmitri, wants to work on customer feedback forms through Claude. Before adding anything, he has two questions: which service will it talk to, and which forms will be within reach?

The Claude marketplace listing for Survey Builder, a plugin made by Jotform Inc., answers both. The plugin connects to `mcp.jotform.com`. As for reach, the listing says: "Connect your Jotform account to work with forms you can access." The forms Dmitri can work with through the plugin are therefore the ones he can access in Jotform. His steps are to add Survey Builder to Claude and then connect his Jotform account, after which he can create, edit and share surveys.